Lower hallucination rates with consistent reliability were one of five reasons Anthropic gives for an adtech company's model selection. The other four were stronger performance in technical validation tasks, advanced code generation for complex implementations, thorough documentation and implementation support, and multi-platform workflow orchestration. Together these factors led Advolve to pick Claude after it evaluated multiple AI models. Anthropic's customer story states them for Claude in general, without a model version.